**Where does my API key go when I call Get Workspace Member?**

I was about to tack my key onto the URL as a query string for the Claude API's Get Workspace Member request. Is that how authentication is done for it?

**Answer:** Anthropic's example for this endpoint puts the key in a header instead. Get Workspace Member, one of the Claude API's beta organization endpoints, is shown authenticating with the API key sent as a bearer token, meaning the word `Bearer`, a space and the key inside the `Authorization` header:

```bash
curl https://api.anthropic.com/v1/organizations/workspaces/$WORKSPACE_ID/members/$USER_ID \
    -H 'anthropic-version: 2026-10-21' \
    -H "Authorization: Bearer $ANTHROPIC_API_KEY"
```

The URL carries only the Workspace ID and the User ID. Keep the double quotes around the `Authorization` header so that the shell substitutes the value of `ANTHROPIC_API_KEY`.